# Questions and answers for authors of official Claude Code plugins using `$.telemetry`

**What implements `$.telemetry`?**
The `telemetry` mod, a plugin built into Claude Code. Its hooks on `telemetry.log` and `telemetry.mark` do the work of those two events, using the nouns handed to its `engine.create` step. Where an engine lacks `$.telemetry`, that step supplies it.

**Where is the interface declared?**
In `types/index.d.ts`, the noun's contract. The mod's own hooks, any mod that calls the noun and any test that answers it all read that one declaration. The hooks module is `hooks/register.ts`.

**Under what name do my rows appear?**
Your plugin's own. An event `<event>` goes out as a built-in's `<name>__<event>` would, and a feature `<feature>` is marked `plugin_<name>__<feature>`. The mod forms `<name>` from the first half of your id, `<plugin>@<marketplace>`: lowercased, words of letters and digits joined by one `_`, 48 characters at most, or `unnamed` if there are none. The full id rides along as `pluginId`.

**What if another plugin shares my name?**
It is served or refused as itself, because the id used is that of the copy that made the call.

**What gets refused for an official plugin?**
An event name that is already `tengu_…`, a property under a CLI-reserved name in any case (for some names, only when the value is a Choice, a string named with the list it is chosen from), and a Choice naming a model. The refusal states the key you sent.

**Do rows describe the session already?**
Yes. Once a session the mod gathers device and account ids, the session's id, model, client type, entrypoint and interactivity, an `env` block and the repository's remote hash. Columns that only the engine could fill, such as process memory or subscription tier, remain empty.